A solo developer has a GitHub Actions job that asks Claude to draft release notes. She would like to remove the secret from the repository settings, yet dreads wiring several trust settings together and guessing whether they line up.

The **Connect workload** wizard handles Workload Identity Federation setup in a single guided flow. As an organization admin, she opens the Workload identity page in the Claude Console, at `platform.claude.com/keys/workload-identity`, and selects **Connect workload**.

The wizard creates all three resources: the issuer, which registers her identity provider; the service account, the non-human identity her job acts as; and the federation rule, which binds the two. It finishes by verifying the connection from end to end.

Should she later prefer scripts to clicking through the Console, the Admin API can manage the same issuers, service accounts and rules programmatically.